Four Claude connectors (links that let Claude reach tools a team already uses) are suited to legal work. Microsoft 365 reaches agreements and memos in SharePoint or OneDrive. iManage reaches the same kinds of documents when a team files them by matter there. Ironclad reaches signed agreements, so Claude can find an NDA already in place with a company. Docusign reaches agreements the team has sent or signed in Docusign. More options, NetDocuments among them, appear in the Claude for legal collection.